**Injecting shared content with the Zoom Video SDK on Linux**

Share frames in the Zoom Video SDK for Linux are sent with `IZoomVideoSDKShareSender::sendShareFrame`, and a rotation can be passed only in the overload that takes separate Y, U and V buffers. The one-buffer overload stops at width, height and frameLength. An application gets the sender through `onShareSendStarted(IZoomVideoSDKShareSender* pSender)`, whose counterpart is `onShareSendStopped()`. Both callbacks belong, in the Zoom plugin's reference in anthropics/knowledge-work-plugins, to `IZoomVideoSDKShareSource`.

```cpp
virtual ZoomVideoSDKErrors sendShareFrame(char* frameBuffer,
                                         int width, int height,
                                         int frameLength) = 0;
virtual ZoomVideoSDKErrors sendShareFrame(char* yBuffer, char* uBuffer, char* vBuffer,
                                         int width, int height,
                                         int frameLength,
                                         int rotation) = 0;
```